**Code review: a colored, two-line Claude Code status line script in Bash**

Submitted script, set as the `command` of the `statusLine` setting. Claude Code passes it session JSON on stdin and displays what it prints:

```bash
#!/usr/bin/env bash
input=$(cat)
model=$(echo "$input" | jq -r '.model.display_name')
used=$(echo "$input" | jq -r '.context_window.used_percentage // 0')
changes=$(git status --porcelain | wc -l)
printf '%b\n' "\033[36m[$model]\033[0m changes: $changes"
printf '%b\n' "\033[32mctx: $used%\033[0m"
```

**Comment 1: the `git status` call.** The script runs frequently during an active session, and `git status` can cause lag. While a slow script is running, the status line cannot update, so the bar shows stale output until the script completes. There is a second consequence: if Claude Code triggers a new update before the slow run has finished, it cancels the in-flight script. Please cache the result or remove the call so that the script stays fast.

**Comment 2: color codes on two lines.** Complex escape sequences, which include ANSI colors like the ones here and OSC 8 links, can occasionally garble the display when they overlap with other UI updates. A multi-line status line that contains escape codes is more likely to have rendering problems than a single line of plain text. This script has both traits. That is not a blocker, since the glitch is occasional.

**Comment 3: fallback.** Should corrupted text show up in the bar, try simplifying to plain text output. Replacing the two `printf` lines with the following removes the escape codes:

```bash
echo "[$model] ctx: $used%"
```